Priya runs IT for a logistics company and has just pushed a rule to every laptop that fences in what Claude's shell commands can touch. She assumes the job is done, until a colleague asks whether that fence also covers the team's hooks and helper servers.

It doesn't. In Claude Code, Bash sandboxing has the operating system limit where shell commands write and which hosts they reach, and an organization requires it through managed settings. Some tools and programs run outside that policy's file, host, and credential limits, and each needs separate handling:

* Claude's file and web tools: permission rules, such as `Read` deny rules
* Command hooks: the `allowManagedHooksOnly` key
* Local MCP servers: managed MCP
* Other processes: review which tools and commands run unsandboxed

Priya should plan these controls alongside the policy, because Bash sandboxing isn't a security boundary.